**My understanding is that the pieces of a Cowork plugin are all just files. Correct?**

Correct. Every component of a Cowork plugin is file-based, and that covers all four kinds: skills, connectors, slash commands, and sub-agents. Anthropic gives this as the reason plugins are easy to build, edit, and share. The company also suggests letting Claude help with the changes: its advice is to try customizing each plugin using Claude so that it fits you and your team.